**I heard Impel's sales training problem was actually a side effect of adopting Claude Code. Is that true?**

Yes, that is how Anthropic's case study on Impel, a maker of AI solutions for automotive dealers, tells it. The training problem grew out of the company's own success. After Impel's product and engineering teams adopted Claude Code, they became, in the team's words, "10x engineers." New features then shipped faster than the customer-facing staff could absorb them. Impel has 150-plus customer-facing reps among nearly 500 employees, and those reps could not learn to sell and support the features at the pace engineering released them. The "10x" label is the Impel team's own description of its engineers.